**A cleanup test that expected the wrong text**

A hotel group's developer writes a tool that tidies up old Claude projects after each seasonal campaign. One test removes a project that is already gone and compares the reply with text copied from an earlier failed read. The test fails because the wording differs.

The Compliance API words this 404 according to the endpoint. The project detail, attachments, and collaborators endpoints return:

```text
No project is found with the provided id.
```

`DELETE /v1/compliance/apps/projects/{project_id}` returns:

```text
No project found with provided id, or it has already been deleted.
```

Both bodies have the type `not_found_error`. The test should assert on status 404 and `error.type`, which are part of the API contract, since messages might be reworded over time. Either error can also appear for an existing project, because the API doesn't return every project in the new projects experience.